`claudeCode.attachSelection` is a setting for Claude Code in VS Code, added in version 2.1.300. Its job is to stop text that is selected in the editor from being added to the user's messages. The changelog files the setting under its VS Code entries, tagged `[VSCode]`.